**Target URI** and **Key** are the labels the new Microsoft Foundry portal gives to a Claude deployment's endpoint URL and API key. Both appear on the deployment's **Details** tab, reached through **Build** and then **Models**. With the **New Foundry** toggle off, the classic layout applies: you deploy from **Model catalog** in the left pane, and **Models + endpoints** under **My assets** lists deployments with their endpoint details.